**Text editor tool and prompt caching**

The text editor tool is a standard client tool on the Claude API, and it has no special interaction with prompt caching. Only the ordinary rules for tool definitions come into play: placing `cache_control: {"type": "ephemeral"}` on the last tool in the `tools` array caches the tool-definitions prefix from the first tool through that breakpoint, and modifying tool definitions invalidates the entire cache.